A developer on a school-newsletter agent copied the code that first stored a Slack login, pasted in new tokens to renew it, and found that the Go types no longer fit. Claude Managed Agents keeps OAuth credentials for MCP servers in vaults, and the Go SDK (beta namespace) uses separate structs for rotating one:

```go
update := &anthropic.BetaManagedAgentsMCPOAuthUpdateParams{
    AccessToken: anthropic.String("xoxp-new-..."),
    ExpiresAt:   anthropic.Time(time.Date(2026, time.May, 15, 0, 0, 0, 0, time.UTC)),
    Refresh: anthropic.BetaManagedAgentsMCPOAuthRefreshUpdateParams{
        RefreshToken: anthropic.String("xoxe-1-new-..."),
    },
}
```

At creation, `AccessToken` and `RefreshToken` are bare strings. For an update, both are wrapped in `anthropic.String`. `ExpiresAt` uses `anthropic.Time(...)` in either case, and the nested `Refresh` value switches to `BetaManagedAgentsMCPOAuthRefreshUpdateParams`. The pointer goes into `OfMCPOAuth` of `BetaVaultCredentialUpdateParamsAuthUnion`, which is the `Auth` value for `client.Beta.Vaults.Credentials.Update`.